A resource teacher receives three versions of a lesson, and the one for students working below grade level has quietly dropped the hardest problems. He wonders whether that counts as good support.

By the Rigor criteria in the rubrics of Anthropic's k12-teacher-skills repository, it does not. The check named "grade-level access for all students" requires that no materials simplify below the standard's cognitive demand without a scaffold that preserves the core challenge. In the evals README's words, "Access supports are additive, not reductive."

The check applies across tiers in differentiated materials, such as the below, at and above proficiency-level versions that the `k12-lesson-differentiation` skill produces. Below-level materials include the full standard, including its hardest cases, with scaffolding, and are not a simplified version of the task. The version he holds would need those problems restored with supports added around them.